The content-creation skill of Anthropic's marketing plugin opens its principles for a call to action (CTA) with two points on wording. First, use action verbs, with "Get", "Start", "Download", "Join", "Try" and "See" given as examples. Second, be specific about what happens next for the reader; the skill says that "Start your free trial" is better than "Submit". The plugin is published in the knowledge-work-plugins GitHub repository.